When your network's HTTP forward proxy intercepts TLS on the outbound connections of a Claude Enterprise MCP tunnel, each image behind an inspected connection has to trust the proxy's certificate authority. You supply that trust by building a custom image that contains the forward proxy's CA certificate. There is a cost: a trusted forward proxy can read the tunnel tokens on those connections. Decide first what the proxy will inspect, then add the CA to the images that decision calls for and to no others.